`proxy.golang.org` and `sum.golang.org`, the Go services for fetching modules and looking up their checksums, fully serve most modules whose host is a well-known public one when used from a Claude Managed Agents (beta) sandbox with `limited` networking. Examples of such module hosts are `github.com`, `golang.org` and `k8s.io`. Anthropic maintains the list of these module hosts, and the environment's `allowed_hosts` field does not change it.